# Troubleshooting: Sign Out User Returns 400

**Applies to:** `POST /v1/organizations/users/{user_id}/sign_out` in the Claude Admin API, the beta endpoint for Claude Enterprise organizations that signs a member out of Claude everywhere.

**First step:** open the response body. A refused request comes back as `400` or `403` with an error that says why, and the specific code is the value of `error.details.error_code`.

**The beta header is missing.** Any request sent without `anthropic-beta: admin-user-sign-out-2026-10-08` gets a `400`. Add the header exactly as written to every call.

**`organization_not_enrolled_in_beta`.** The beta that the endpoint depends on is not enabled for your organization. Sending the header does not enable it. The error message names the beta value in question.

**`cannot_sign_out_primary_owner`.** The `user_id` belongs to the organization's primary owner. Switching credentials will not help, since no API key or token can sign out that member.

**`cannot_sign_out_self`.** The `user_id` identifies the same user that your API key or token belongs to. A credential cannot sign out the person it acts for, so a script that loops over many members should skip that user along with the primary owner.

**None of these match.** Check the status again. Refusals tied to the target's privileges, such as `cannot_sign_out_owner`, arrive as `403`, and so does `sandbox_egress_restricted`. Like any method of the API, the endpoint can also return the general HTTP errors.